**`reg export` for a Claude Desktop policy on Windows**

The `reg export` command below writes a Claude Desktop policy deployed by Group Policy or Intune to `claude-policy.reg`, ready for import into the Enterprise Admin Console. Run it in Command Prompt on a device that has the policy, from a folder that doesn't sync to a cloud drive:

```bat
reg export HKLM\SOFTWARE\Policies\Claude claude-policy.reg /y
```

Replace `HKLM` with `HKCU` if no file appears or the console reads no settings from it. The file contains every value in plain text, including any credential the policy sets, so delete it after the upload.